Two mistakes cost a self-hosted Claude Managed Agents server the encrypted credentials in its PostgreSQL database: misplacing the sole copy of the encryption key, and writing another value over it. In either case, the credentials encrypted under that key are gone. The key in question is supplied through the environment variable `CMA_STORE__CREDENTIALS_ENCRYPTION_KEY`, and its setting name is `store.credentials_encryption_key`.